**Help desk thread: "Do I need my own Agent Skill for the board pack?"**

**Request.** I build a monthly board pack with the Claude API: slides, a spreadsheet with charts, a cover memo and a formatted PDF. A colleague has a house-style Skill on claude.ai named in her notes as "Claude Board Style". What do I need?

**Reply.** Anthropic's four pre-built Agent Skills cover the file work:

- Slides: `pptx` creates presentations, edits slides and analyzes presentation content.
- Spreadsheet: `xlsx` creates spreadsheets, analyzes data and generates reports with charts.
- Memo: `docx` creates Word documents, edits content and formats text.
- PDF: `pdf` generates formatted PDF documents and reports.

In the Messages API, list each Skill's `type` and `skill_id` in `container.skills`, and include the code execution tool, since Skills run in its container.

The house style is a custom Skill, and her claude.ai upload won't reach your API calls. Custom Skills don't sync between surfaces in either direction, so upload it again through the Skills API (`/v1/skills`). After that, all members of your API workspace can access it.

**Follow-up.** Can I put "Claude Board Style" in the `name` field of its `SKILL.md`?

**Reply.** No. A `name` allows only lowercase letters, numbers and hyphens, so the capitals and spaces are out, and underscores would be too. Lowercasing it to `claude-board-style` still fails, because `claude` and `anthropic` are reserved words that a name cannot contain. The limit is 64 characters, and XML tags are not allowed. `board-style` meets every rule.